**Keeping credentials and step order out of the model's hands**

In Anthropic's Claude Commerce Agents, only the result of a service call reaches the model. The call itself happens on the server inside a backend method, authenticated with whatever credential the host keeps for that session. Fixed sequences of steps are likewise enforced in the backend. A deployment mapping its systems can find identity and credentials, ordered flows, checkout, products with options, and figures the platform cannot supply covered in the guide `docs/backends.md`.